**Q: How do I give a deployment's sessions files, repos and credentials through the Anthropic Terraform provider, and what are the limits?**

The `anthropic_beta_deployment` resource has optional arguments for these. Use `resources` to mount things such as repositories or files into each session's container, up to a maximum of 500. Use `vault_ids` to list vaults of stored credentials that the agent can use during sessions created from the deployment, up to a maximum of 50. Two more optional arguments describe the deployment. `metadata` is a map of arbitrary string key-value pairs, limited to 16 pairs, with keys up to 64 characters and values up to 512 characters. `description` is a string saying what the deployment does.